# Pre-merge checklist: a Java service that uses `FoundryBackend` leaves SDK v2

Use this list when a service built on the Claude Java SDK's `FoundryBackend` class moves from v2 to the next major version, which sends Claude API version `2026-10-21`. It covers four items: the backend URL, hand-built requests, the version header and the license.

1. **Replace `getBaseUrl()` on `FoundryBackend`.** The method has been removed. Call `baseUrl()`, which tells you the URL that requests are sent to: either the base URL that you set or the one derived from the resource. Expect it to end in `/anthropic`, and adjust any assertion on the string to match.

2. **Add a base URL to each `HttpRequest` that you construct.** Test fixtures are a typical place to find them. Without the base URL, `build()` throws an `IllegalStateException`. The working form is:

   ```java
   HttpRequest request = HttpRequest.builder()
       .method(HttpMethod.GET)
       .baseUrl("https://api.anthropic.com")
       .build();
   ```

3. **Reread your interceptors.** These are the pieces of your code that handle a request before it goes out. In v2 they ran ahead of the backend step that added `anthropic-version`. The client now puts the default `anthropic-version` header on the request earlier, so it is present when an interceptor looks. An interceptor that sets its own version must use `replaceHeaders`, since `putHeader` adds a second value.

4. **Update license records, if you keep them.** The release for `2026-10-21` moves from the MIT License to the Apache License, Version 2.0, and no `com.anthropic` artifact is left out. This item involves no change to code.